Editing trust policies role by role is the plan at a drone-mapping company, whose storage test lists many failures headed by "Anthropic could not assume the verify role".

One cause may explain them all. In Enterprise Frontier Safeguards (EFS, beta), a single AWS organization policy that refuses Anthropic can fail every **Test setup** check for an Amazon S3 bucket, and the setup files then need no change.

When the roles don't have fixed names, or the bucket has passed before, check in order:

1. The AWS setup completed with the **Connect storage** dialog's file or values, in the account and region entered.
2. The dialog's command ran exactly as shown.
3. No AWS organization policy blocks Anthropic.

If step 2 reveals that someone changed the bucket name, tell your Anthropic account team. After a fix, click **Test again**.